**We run Claude Code on Amazon Bedrock, and I've read that I can override which cross-region inference profile it picks from `AWS_REGION`. Is that correct?**

That is correct as of Claude Code 2.1.224. That release added the environment variable `ANTHROPIC_BEDROCK_REGION_PREFIX`. Without it, the cross-region inference profile is the one derived from `AWS_REGION`. With it set, Claude Code on Bedrock prefers the specific profile you indicate. The notes for a later release, 2.1.354, give one value as an example, which moves all models to global profiles:

```bash
ANTHROPIC_BEDROCK_REGION_PREFIX=global
```